Building a model picker that puts Claude Opus 4.5 and Claude Opus 4.6 under one heading does not call for parsing each model's `id`. The Claude Models API already labels both with the value `opus`. Grouping code should handle two further cases: a `null` value, returned for a model that is part of no line, and unfamiliar values, because Anthropic might introduce additional lines. The field to read for this grouping is `line`, present on every model in the response.